**Changing the teammate display for one session or in settings in Claude Code**

To change how agent team teammates are displayed in a single Claude Code session, pass `--teammate-mode`, which outranks the saved setting for that session. A lasting choice belongs in a user, project, local, or managed settings file. If teammates appear in a mode you didn't set there, check `~/.claude.json`, because a value stored in it by an older version is still read. The saved key is `teammateMode`:

```json
{ "teammateMode": "auto" }
```